A woman who runs a small design studio likes the idea of viewing her month-end results on one visual page. Her concern is that she would lose the spreadsheet, which she still needs, and the short summary she reads in chat.

She keeps both. The close-month skill, part of Anthropic's Small Business plugin, tells Claude to render the merged close as one HTML artifact, a single page built in the plugin's house artifact style, which the skill references at `../../shared/artifact-style.md`. The merged close combines the reconciled books, the cash forecast and the open items. The skill describes the artifact as "additive to the chat recap and the packet files, never instead of them." At the end of a run the studio owner has three things: the one-paragraph recap in chat, the close packet files, and the HTML page.